Baseline latency gives a general idea of how fast a Claude model is. It is defined as the time the model takes to process the prompt and generate the response, and it does not take input and output tokens per second into account. It differs from time to first token (TTFT), which measures only the interval from sending the prompt to the first generated token.